An insurance back office runs an agent that clicks through an old desktop claims program. It works on Claude Opus 5.5 through Amazon Bedrock, but after the team changes the model to Claude Opus 5.6, every request fails with a 400 error.

The cause is the version of the computer use tool, which lets Claude perform actions on a computer. On Amazon Bedrock, Claude Opus 5.5 and Claude Sonnet 5.5 accept `computer_20251124`, while Claude Opus 5.6 rejects it. The fix has three parts: declare `computer_toolset_20260801`, drop the earlier version's beta header, and update the agent loop. In Python, the tool entry takes no name or display dimensions:

```python
tools=[{"type": "computer_toolset_20260801"}]
```

The loop must handle every `tool_use` block in a turn, read the action from each block's `name` instead of `input.action`, and echo each block's `toolset_name` on the matching result.